**Q: Two hook questions for Claude Code. Is there an env var with the project folder, and is there a switch that turns hooks off? Since when?**

Both exist, and they arrived about two weeks apart. The environment variable is `CLAUDE_PROJECT_DIR`, which Claude Code 1.0.58 (July 23, 2025) added for hook commands. The setting for turning hooks off is `disableAllHooks`, added in version 1.0.68 (August 4, 2025).

Keep the two kinds of name apart: `CLAUDE_PROJECT_DIR` is an environment variable that hook commands get, and `disableAllHooks` is a setting. On a build from 1.0.58 up to but not including 1.0.68, the variable was present and the setting had not yet been added. `claude --version` tells you which side of those releases you are on.